A Ruby developer building a newsletter editor is moving Claude Messages API calls from plain hashes to typed Ruby classes, and needs to carry over the setting that shows reasoning summaries. That setting is `display`, the field of `thinking` that sets which text thinking blocks hold, and Ruby has two spellings for it.

A plain Ruby hash takes `display:`, matching the API name:

```ruby
thinking = { type: "adaptive", display: "summarized" }
```

The typed Ruby class spells the same field `display_`, with a trailing underscore. The refactor therefore writes `display_` wherever the typed class is used and keeps `display:` wherever a plain hash remains.

Both spellings refer to one API field, whose values are `"summarized"`, `"omitted"`, `"updates"` and `"titles"`. The last two need the beta headers `thinking-display-updates-2026-08-18` and `thinking-display-titles-2026-12-01` respectively.